The failure log of a hotel-review summarizer said only "something went wrong" beside a dozen rows. Its developer wanted each line to name the kind of error that Claude's bulk run had hit, and had been trying `result.error.type`.

The field sits one level deeper. When a request inside a Message Batch (Claude API requests submitted together) fails, its result has the type `:errored`, and the Claude Ruby SDK exposes the error type at `result.error.error.type`, with `error` appearing twice.

```ruby
client.messages.batches.results_streaming(batch.id).each do |entry|
  result = entry.result
  next unless result.type == :errored
  puts "[#{entry.custom_id}] #{result.error.error.type}"
end
```

Logging `entry.custom_id` alongside identifies which hotel's request failed, which matters because results arrive in any order. The comparison uses the Symbol `:errored`; a string would never match.